A support engineer has read a forum post and a user's bug report, both saying that the Claude API refuses a certain input. She is patching the Anthropic TypeScript SDK and wants her new error message and her pull request to state that refusal as fact.

The `CLAUDE.md` contributor guide in anthropics/anthropic-sdk-typescript sets a requirement before she can write it. A claim such as "the API rejects X" must be checked against the official API docs before it appears in a comment, an error message, or a PR. The guide says that a third-party page or a bug report doesn't count as a source for such a claim, which rules out both the forum post and the user's report. She looks the behavior up in the official docs first and writes the statement only if those docs support it.